A support agent at a car-sharing company opens a data request that looks different from the usual ones. The sender has copied a regulator and wants "all data including internal communications about me." He doesn't know whether to handle it himself.

The dsar-response skill in Anthropic's claude-for-legal privacy-legal plugin tells Claude to check escalation triggers for a Data Subject Access Request (DSAR) and route the request according to the escalation table in the plugin's CLAUDE.md configuration file. It lists five triggers:

- The requester is, or might be, a plaintiff, opposing counsel or journalist.
- The scope is unusual, as in the wording above.
- A litigation hold covers the individual's data.
- The requester disputes a previous DSAR response.
- Any regulator is cc'd or mentioned.

This request meets two triggers, unusual scope and a copied regulator, so it is routed before the work proceeds.